Priya runs a small agency and uses agent sessions to draft client proposals. She tracks which drafts are finished in a spreadsheet of session IDs, and it keeps falling out of date. The Claude Agent SDK for Python (`claude-agent-sdk`) can store that label on the session itself with `tag_session()`:

```python
def tag_session(
    session_id: str,
    tag: str | None,
    directory: str | None = None,
) -> None
```

The function is synchronous, so Priya calls it without `await`. She can retag a draft as often as its status changes, because repeated calls are safe and the latest tag replaces earlier ones. Passing `None` as `tag` clears it. If she leaves out `directory`, the SDK looks for the session across all project directories.

```python
from claude_agent_sdk import tag_session

sid = "550e8400-e29b-41d4-a716-446655440000"
tag_session(sid, "draft")
tag_session(sid, "sent")   # the tag is now "sent"
tag_session(sid, None)     # the tag is cleared
```